**Blocking every tool except an approved few**

Administrators who want Claude to reach only vetted tools on a managed MCP server can block all tools with a wildcard and list the exceptions by exact name. Claude Desktop on third-party (3P) deployments supports this, Code sessions included. A marketplace plugin's own server is the exception, because there an exact `"allow"` loses to the wildcard block. Elsewhere, this deny-by-default posture is written in `toolPolicy` on the `managedMcpServers` entry, shown with placeholder names:

```json
"toolPolicy": {
  "*": "blocked",
  "vetted_tool_one": "allow",
  "vetted_tool_two": "allow"
}
```